A contracts manager finished her team's setup interview months ago and now needs to swap a single setting. Repeating the full interview seems wasteful, and she would rather not open a YAML file and edit it herself.

The commercial-legal plugin (the Commercial Counsel plugin) in Anthropic's claude-for-legal GitHub repository includes a skill named `customize` for this job. She types:

```
/commercial-legal:customize
```

The skill works on her commercial contracts practice profile, the team configuration written by the cold-start interview that the plugin runs on first use. It lets her change one thing without re-running that whole interview and without hand-editing YAML. For the argument she can give a section name or describe what she wants to change; the hint reads `[section name, or describe what you want to change]`.